**Experienced with CloudFormation, so my instinct is to redeploy. I changed `RoleDigest`, EFS can't assume the verify role, and the successful stack predates this bucket. Go ahead?**

Read `BucketName` on that stack's **Outputs** tab first. This applies to customer-owned Amazon S3 storage for Enterprise Frontier Safeguards (EFS, in beta), when **Test setup** reports "Anthropic could not assume the verify role" and the stack's **Created time** on **Stack info** is older than your first deploy for this bucket.

If `BucketName` shows this bucket, your deploy changed another bucket's stack. Run nothing more, and contact your Anthropic account team at once. If it shows another bucket, leave that stack alone and run the **Connect storage** dialog's command for this bucket exactly as shown.